The `ETag` header matters to storage that serves file downloads for a Claude connector under the experimental `io.modelcontextprotocol/files` MCP extension. Where the storage supports it, every response for a file should carry the same strong `ETag`; without one, Claude might not finish a large download. Two further rules govern the same responses. The file goes out uncompressed, and the status is `200` or `206`. A redirect fails the download, and so does any other status.